**Can reference files in an Agent Skill link onward to more reference files?**

*I was planning a tidy tree: `SKILL.md` points to an index, the index points to topic files, and those point to appendices. Any objections?*

That design goes against the Agent Skills guidance, which is to keep file references one level deep from `SKILL.md` and to avoid deeply nested reference chains. Your plan puts the appendices three hops from the main file. Flatten it by having `SKILL.md` point straight at each file the agent may need, using relative paths from the skill root:

```markdown
See [the reference guide](references/REFERENCE.md) for details.
```

Give topic files such as `references/finance.md` or `references/legal.md` their own direct links in the same way, and drop the intermediate index.